A freelance developer has just signed a small cookbook publisher as a client. Nothing exists yet in Sanity for this client: no project, no definition of what a recipe contains, no starter entries. He wonders whether Claude can help only with content that is already there or also with a blank start.

According to its Claude marketplace listing, the Sanity connector handles the blank start too. The listing says users can "set up entirely new projects – schemas, content, and configuration – just by chatting with Claude." Those three parts cover what the developer lacks: schemas, which define the structure of the content, the content itself, and the project's configuration. The connector's tool list includes create_project, create_dataset, deploy_schema, create_documents_from_json and add_cors_origin, names that correspond to these setup steps.